**Q: I read that the Zoom Electron Meeting SDK package README tells you to install Electron 33 but also says anything from Electron 10 up isn't supported. Is it really that contradictory?**

That reading is right, according to the Zoom plugin for Claude in the anthropics/knowledge-work-plugins repository. Its Electron Meeting SDK troubleshooting page, "Deprecated and Contradictions", records both statements from the same SDK package README. In one place the README mentions installing Electron `33.0.0`. Elsewhere it says the sample app currently does not support Electron 10 or above. Version `33.0.0` falls inside the range that the second statement excludes, so the two pieces of guidance conflict, and the plugin lists this first among the four issues it observed.